**Inventory audit: which workloads can run Claude without thinking?**

An engineering lead listed four workloads and checked each one against the rules for turning off thinking, the option that makes Claude answer with no reasoning first.

**Workload 1: a tagging job on `claude-opus-4-7` through Amazon Bedrock.** It qualifies. The supported model IDs are:

- Opus: `claude-opus-5`, `claude-opus-4-8`, `claude-opus-4-7`, `claude-opus-4-6`, `claude-opus-4-5-20251101`
- Sonnet: `claude-sonnet-5-5`, `claude-sonnet-5`, `claude-sonnet-4-6`
- Haiku: `claude-haiku-5-5`, `claude-haiku-4-5-20251001`

**Workload 2: a labeler on `claude-sonnet-4-6` through Microsoft Foundry.** This one qualifies too. The feature is stable on Microsoft Foundry, as it is on the Claude API, Claude Platform on AWS, Amazon Bedrock, Amazon Bedrock (bedrock-runtime), and Claude Models on Google Cloud in both the Anthropic managed and Google managed forms. It is eligible for zero data retention (ZDR), with restrictions that apply to Covered Models.

**Workload 3: a router about to move to Claude Sonnet 5.6.** It stops qualifying after the move. Claude Sonnet 5.6 is absent from the list because it always thinks. The lead noted `low` effort as the starting point for the migrated router, effort being the setting that is lowered to get faster or cheaper responses.

**Workload 4: an agent built on Managed Agents.** The product rules it out, whichever model the agent uses. Thinking is always on in Managed Agents, and only Messages API requests can turn it off. The remedy recorded for this workload was lower effort on the agent's model.